**Unexpected files in a pull request**

Sofia reviews changes for an open-source Claude Code plugin. A contributor's pull request was meant to alter one skill, yet it also includes a timestamped folder containing a `report.html` that nobody wrote by hand.

That folder came from testing. The contributor ran `claude plugin eval`, the command in Claude Code v2.1.269 or later that scores a plugin against its test cases. Each run writes output into the plugin's `evals/results/` directory, which sits beside the case directories, with reports at paths such as `evals/results/2026-09-10T17-02-11-482Z/report.html`.

This directory should be added to `.gitignore`. With the plugin at the root of the repository, Sofia adds one line:

```text
evals/results/
```

The entry covers only the generated results, so the case directories under `evals/` can still be committed and reviewed.